# Code review: a Python error handler for the Claude Tag API

This function advises on failed calls to the Claude Tag API, a beta for Claude Enterprise organizations. It takes the HTTP status and the parsed JSON error body.

```python
def advise(status, body):
    code = body["error"]["details"]["error_code"]
    if status == 404:
        return "fix the ID in the path"
    if status == 403:
        return "get a new key"
    raise ValueError(code)
```

**Comment 1.** A response might carry no error code, so the lookup can crash. Use `body["error"].get("details", {}).get("error_code")`.

**Comment 2.** Not every `404` concerns the path. Settings and channel errors use status `400`, with one exception: `environment_not_found` arrives as `404`. It means that `settings.environment_id` names no environment or runner pool that the organization can use there, so that setting is what needs correcting. The related code `environment_archived` is a `400` and is fixed by naming an active environment.

**Comment 3.** All access errors share status `403`, so the advice has to depend on the code. For `organization_level_scoped_api_key_required`, whose message is "this API takes a scoped API key that is bound at the organization level", the primary owner should be asked for an Enterprise Admin API key that belongs to the organization as a whole. For `api_key_scope_missing`, the key needs the scope that the endpoint requires.

**Comment 4.** Don't raise on an unknown code. Handle it by its HTTP status.

```python
ADVICE = {
    "environment_not_found": "correct settings.environment_id",
    "environment_archived": "name an active environment",
    "organization_level_scoped_api_key_required":
        "ask the primary owner for an organization-level key",
    "api_key_scope_missing":
        "use read:claude_tag for reads, write:claude_tag for changes",
}

def advise(status, body):
    code = body["error"].get("details", {}).get("error_code")
    return ADVICE.get(code, f"handle by status {status}")
```

When logging messages, remember that "place" in them refers to a channel or a workspace.